"Most teams deploy an agent, watch it work, and move on," says the description of one on-demand Anthropic webinar. The alternative it describes is an agent that pays attention to the corrections a team makes and revises its own skills in response, aiming for better results on the next attempt. The company credited with building such agents on Claude is Warp, and the webinar is "How Warp builds self improving agents on Claude".